A fixed numeric `code`, a mandatory `message` that SHOULD stay within one concise sentence, and an optional `data` value left to the sender (error details or nested errors, for example) make up this shape in Model Context Protocol (MCP) schema version 2026-07-28:

```ts
interface ParseError {
  message: string;
  data?: unknown;
  code: -32700;
}
```

The fields come from the base `Error` object, with `code` overridden. Besides `ParseError`, the types `MethodNotFoundError` (-32601) and `InvalidRequestError` (-32600) are built on `Error` in the same way.